The La Growth Machine extension for Claude lists five tools for reading and finding conversations on the La Growth Machine (LGM) sales outreach platform. They are `get_conversation_messages`, `get_conversations_to_reply`, `get_unread_conversations`, `get_favourite_conversations` and `search_conversations`. The fourth name uses the British spelling "favourite". Reading conversations is one of the capabilities that the extension's Claude marketplace listing states.